Priya maintains a remote connector for a floor-plan tool, and its interactive editor already renders inside Claude. Her users complain that they have to type "open the floor planner" into a chat every morning just to reach it.

A global entry point removes that step. It is a mark on one of the connector's tools. Once a tool is marked, Claude can list the connector's MCP App (the interactive UI the connector renders in Claude) on the Artifacts page at claude.ai/artifacts. People open the app from there without asking Claude for it, and they can pin it to the sidebar.

The feature is meant for developers of a remote connector whose MCP App already renders in Claude. It also depends on the organization having access, the connector being Verified or custom, and the user having the unified Claude experience that combines chat and Cowork.